A podcast producer notices that the copyright complaint which got his episode pulled has no sworn statement in it, and he assumes the host must now put the episode back. The takedown skill in Anthropic's claude-for-legal ip-legal plugin treats this more cautiously in respond mode (`/ip-legal:takedown --respond`). It counts a DMCA notice as defective if it is missing any of the §512(c)(3)(A) elements, lacks the perjury statement, or is signed by someone without apparent authority. His notice would fall in that group. According to the skill, a defective notice is not properly compliant, but the host may still act on it. What changes is the balance between the parties: the sender's exposure under §512(f), which creates liability for knowing material misrepresentations, rises, and the recipient's leverage rises too.